**Q: I've got a refactor that spans a bunch of files and I haven't used Claude Code for anything this big. Which mode should I start in?**

Start in **plan** mode. It's the recommended starting point in Claude Code for any change that touches multiple files, and a refactor is the typical case. Plan is one of the permission modes, the settings that decide how much Claude may do without asking. In it, Claude proposes the work and nothing changes until you approve.

The reason to begin there is trust: reading a full proposal shows you what Claude will do before any file moves. Press **Shift+Tab** until you see "plan", then describe the refactor. You aren't locked in, because the same keystroke cycles to the other modes.